**Q: Got a concrete case where a short prompt made Claude include things it shouldn't have?**

A Claude Academy example for Claude Platform shows one. A dentist's booking app sent this prompt and would have texted the reply to the patient:

```
Write a reminder for this appointment.

Patient: Dana Okafor
Date: Thursday, March 12
Time: 2:30 PM
Treatment: Root canal, second visit
```

The recorded reply named the treatment, "Root canal (second visit)", which other people could see on Dana's locked phone. It also offered tips on eating a light meal and arriving about 10 minutes early, though advice about the visit should come from the dentist. Both faults came from omissions: the prompt never said that others could see the text, and never said what the reminder should cover.